**There seem to be two places to get token numbers in the Anthropic Python SDK. When do I use which?**

The choice depends on whether the request has been made yet. Beforehand, `client.messages.count_tokens(...)` counts the tokens of what you intend to send. Afterward, the `usage` property on the response from `client.messages.create(...)` reports the exact usage for that request, with both input and output tokens:

```python
from anthropic import Anthropic

client = Anthropic()
messages = [{"role": "user", "content": "Hello, world"}]

count = client.messages.count_tokens(model="claude-opus-5-6", messages=messages)
print(count.input_tokens)

message = client.messages.create(
    max_tokens=1024, model="claude-opus-5-6", messages=messages
)
print(message.usage)
```

A printed `usage` value has the form `Usage(input_tokens=25, output_tokens=13)`.